Blocking a destructive Claude API tool call until someone signs off is best done in code that runs the tools itself and asks just before calling the function: the manual agentic loop. An app already on the beta tool runner, which executes functions automatically, depends on its language. In TypeScript, Java, PHP and Ruby, taking over the loop can stop the function, but in TypeScript and PHP pushing only the assistant turn, without a `tool_result` per call, lets the tools run. Takeover doesn't stop it in Python or C#. Go's `AppendMessages` doesn't take over, so the check belongs in the tool's handler.